**`disableAutoMode` and Claude Desktop on 3P Code sessions**

`disableAutoMode` is a key in a Claude Code managed-settings file. When such a file is deployed separately and sets the key to `"disable"`, Code sessions in Claude Desktop on 3P lose Auto mode, the mode in which a safety classifier reviews and blocks risky actions. This holds whatever value Claude Desktop's own `autoModeEnabled` key has, including `true` or no value.

```json
{
  "disableAutoMode": "disable"
}
```